Every time Nadia, a graduate researcher, asks an assistant for a summary, she first picks out the relevant notes herself, and afterward copies the reply into a document, fixes it up, and saves it before sending it to her advisor.

Claude Cowork removes both chores once it has a working location. Nadia selects Work in a folder in the chat bar and chooses either a folder on her computer (in the Claude desktop app) or a Project. From then on, Cowork finds the relevant material on its own, so she doesn't have to point at each note. It writes the result into that same location as a real file, which she can open, share with her advisor, or continue editing. Her part is to describe the result she needs.